# Design note: credentials in a self-hosted sandbox on Kubernetes

This note describes how credentials shape the operation of Claude Managed Agents self-hosted sandboxes installed with the `cma-sandboxes` Helm chart.

**The environment key stays with the dispatcher.** The dispatcher is the deployment that makes sandboxes for sessions. It is the only reader of the environment key, which is held in the `cma-environment` Secret as `ANTHROPIC_ENVIRONMENT_KEY`. The worker has to function without that key, and it gets the secret payload of its work item through `ANTHROPIC_WORK_SECRET_FILE`. Support for both behaviors first arrived in release 1.32.0 of the `ant` CLI, which explains why the worker requires that version or a newer one.

**Session tokens expire.** Sandboxes are handed session tokens issued under the environment key, and each token lasts for a limited time. If expiry arrives while a sandbox is still running its session, the server drops that sandbox. A design should therefore not assume that a sandbox can go on serving a session past the life of its token.

**A message restarts the flow.** After the server has dropped a sandbox for an expired token, new work is queued when the session receives its next message. An application that drives long sessions should treat that next message as the event that puts work back in the queue.

**Key rotation touches tokens too.** Tokens already handed to sandboxes were issued under the old key. Where revoking a key also ends the tokens issued under it, those sessions lose their work in progress. The old key should be revoked only once the sessions that started under it have gone idle.